Section 6 of the GNU GPL v3.0 requires Installation Information, the methods, keys and other information needed to install and execute modified versions, to accompany the Corresponding Source in one situation. Object code is conveyed in, with or specifically for use in a User Product (a consumer product or something made for incorporation into a dwelling), as part of a transaction transferring the right of possession and use in perpetuity or for a fixed term. The requirement does not apply if neither the conveyor nor any third party retains the ability to install modified object code on the product, for example when the work is installed in ROM.